An expense-review script searches Claude's written reply for the words "approve" or "reject" using a regex. That pattern matching is recovering structured intent from free-form text, which signals a design that should change. The verdict should arrive as a call to a tool, and its fields should be defined in that tool's schema instead of being inferred from prose. The Claude API feature for this is tool use.